# Post-incident review: the offboarding retry that ran on Monday

**System:** an offboarding job that calls the revocation endpoint of Claude Platform OAuth, `https://auth.claude.com/v1/oauth/revoke`. Claude Platform OAuth is a Beta Service, so its behavior can change.

**What happened.** On Friday evening the job sent `user_profile_id`, which asks to end all of our app's connections on one user profile. The endpoint returned `503`, and the job parked the request for manual review. An engineer replayed it on Monday, got HTTP 200 with a short `revoked_connection_ids` list, and closed the ticket.

**What we misread.**

1. A `503` means the request didn't finish, and nothing it did is rolled back. Connections that Friday's call ended stayed ended. A retry handles the remainder and lists only what it ended itself, so the short list was normal.
2. With `user_profile_id`, the retry must come within a day. Monday's replay still ended active connections, but it didn't revoke what was left of the connections that Friday's call ended, such as their OAuth tokens.

**Repair.** We sent each stored `connection_id`, which revokes those leftovers and can be retried at any time.

**Changes to the job.**

- It retries a `503` with backoff, the same parameters and a new client assertion (the short-lived JWT from our identity provider that authenticates the app).
- It also backs off and retries on `429`, caused by too many failed requests from our IP address, and on `500`, a processing failure that we report to support if it recurs.
- It never retries a status-only `400`, where a parameter exceeds its length limit and needs correcting, or `501`, where Anthropic has turned the endpoint off and we contact support.
- It no longer assumes a body shape for these status-only refusals. The body might not be JSON, and when it is, `error` is an object.